Version 0.7.0 (2024-01-31) of `@anthropic-ai/bedrock-sdk` restructured Anthropic's TypeScript Bedrock SDK to rely on the main `@anthropic-ai/sdk` package instead of duplicating everything. All subpath imports broke, such as `@anthropic-ai/bedrock-sdk/resources/completions`. Types also stopped being exported through the default import, including `AnthropicBedrock.Completion`, `AnthropicBedrock.APIError` and `AnthropicBedrock.HUMAN_PROMPT`. Replacing `@anthropic-ai/bedrock-sdk` with `@anthropic-ai/sdk` in those imports fixes the problem:

```diff
- import AnthropicBedrock from '@anthropic-ai/bedrock-sdk';
+ import Anthropic from '@anthropic-ai/sdk';

- type Completion = AnthropicBedrock.Completion;
+ type Completion = Anthropic.Completion;
```